**Reference card: reading a 400 from a `limited` sandbox**

Three message patterns account for the restriction errors with status 400 that the Claude API returns to code in a `limited` cloud sandbox. Such sandboxes are part of Claude Managed Agents, in beta under the header `managed-agents-2026-04-01`.

| Message | How it matches | Triggering call |
| --- | --- | --- |
| `cannot be redeemed from a sandbox with restricted network access; retry without it` | Included in the message | A Messages API request that redeems a fallback credit |
| `Requests sent from a sandbox with restricted network access are not allowed to validate a credential.` | Start of the message | Validation of an `mcp_oauth` vault credential |
| `Requests sent from a sandbox with restricted network access are not allowed to use this endpoint.` | Start of the message | Any other restricted call that fails with 400 |

**Common action.** For all three rows, make the call from outside the sandbox.

**First row.** The credit error offers a second path, which is to retry the request without the credit. This row is also conditional: in best-effort mode the API never sends this 400, and a retry with no assistant message appended runs at the normal price.

**Second row.** This wording is tied to validating a vault credential of the `mcp_oauth` kind.

**Third row.** The same sentence can carry a different status. When it arrives as a 403, the request was trying to create or update a vault or a vault credential. Record the status alongside the text so that the two cases stay distinct.